**Code that expects a thinking block on every loop iteration**

An agent harness that assumes each Claude response in a tool-use loop opens with a thinking block rests on a guarantee that does not exist. Follow-up requests that merely process tool results may come back with no thinking. Turning up the amount of work Claude invests does not close that gap: skipping is possible on such requests whichever level the Claude API's `effort` parameter is set to.